Two contributors disagree in a review thread, and one of them has pasted an explanation from a forum post without saying where it came from. A newer participant, a support technician making her first contribution, wants to know what behavior the project expects. The code of conduct in the contributing guide for the Zoom plugin, a partner-built plugin in anthropics/knowledge-work-plugins, has four points. Contributors are asked to be respectful and constructive, to focus on improving the documentation, to credit sources appropriately, and to follow Zoom's developer terms of service. Applied to this thread, the disagreement should stay on what would make the page better, and the pasted explanation needs credit to its author. She quotes the four points in her reply and suggests adding the attribution.